**How to set up Claude Cowork for an account health summary**

These steps prepare Claude Cowork to rate one customer account. The example account is Northwind.

1. **Open the connector settings.** In Cowork, go to Customize → Connectors. Connectors let Cowork work directly with your systems, and you control the permissions and access.

2. **Connect the suggested tools.** For account tracking these are Salesforce, Google Drive and Zendesk. Zendesk is added as a custom connector. With it, Cowork can read open and recently solved tickets, so the health call reflects what the support team is actually seeing.

3. **Build a working folder.** Drag the files you'll use into one folder on your machine: the usage export, the success plan, and the latest NPS (Net Promoter Score) responses. A folder such as `Accounts / Northwind / health` does the job.

4. **Point Cowork at the folder.** Cowork reads its inputs from there and writes the finished health summary back to the same place.

5. **Create a project if the account is ongoing.** Making a Cowork project from that folder keeps your health criteria, instructions and memory attached to it.

6. **Send the prompt.** Copy this into Cowork, replacing Northwind with your own account's name:

```text
From the usage data, open Zendesk tickets, NPS responses, and success plan for Northwind, write the account health summary to the account folder: call it red, yellow, or green with the reason in one or two sentences, then the two actions to take this week.
```

When the task finishes, look for the summary in the working folder from step 3.